There are two ways to resume a Claude Managed Agents session that has gone idle at its spending cap, and both use `POST /v1/sessions/$SESSION_ID`. One raises the cap by sending a larger `max_list_cost`. The other drops the cap entirely with `{"budget": null}`, and that removal is one-way. A session paused for this reason can be recognized by `stop_reason: budget_reached`.